**Q: Why won't I see words like "scaffold" or "CER" on worksheets from the `k12-lesson-differentiation` skill?**

Anthropic's skill bars instructional-design terminology from student pages. Its reasoning is that these are teacher words, and on a worksheet they read as labels about the student, not for the student. "CER" is written out as *Claim / Evidence / Reasoning*, so "Write a CER" becomes "Explain your claim with evidence and reasoning". The barred list also includes "sensemaking check", "formative check", "misconception", "scaffold", "tier", "differentiation" and "anchor task". Student wording takes their place, such as "Check your thinking", "Try this together" and "If you finish early". The rule applies to all tier documents.